# The lifecycle of a Zoom Video SDK for Web session

The Zoom Video SDK for Web is a JavaScript library for building custom video sessions in the browser. The video-sdk/web skill of the Zoom plugin, a partner-built Claude plugin in Anthropic's knowledge-work-plugins repository, describes the SDK's lifecycle as strict. Breaking the order causes silent failures.

There are five steps. The app creates a client, initializes it, joins a session, obtains the media stream, and then starts video or audio:

```
1. Create client:     client = ZoomVideo.createClient()
2. Initialize:        await client.init('en-US', 'Global', options)
3. Join session:      await client.join(topic, signature, userName, password)
4. Get stream:        stream = client.getMediaStream()
5. Start media:       await stream.startVideo() / await stream.startAudio()
```

Step 4 is where the order matters most. The media stream is the object that controls video, audio, screen share and devices, and `client.getMediaStream()` works only once `client.join(...)` has completed. An earlier call returns undefined. The skill ranks this as the #1 issue that causes video or audio to fail.

```javascript
// WRONG
const stream = client.getMediaStream();  // undefined!
await client.join(...);

// CORRECT
await client.join(...);
const stream = client.getMediaStream();  // Works
```

With a valid stream in hand, the app displays a participant's video through `attachVideo()`. The method `renderVideo()` is deprecated and should not be used. A call to `attachVideo()` takes a user ID and a quality value from the `VideoQuality` enum, which is imported from `@zoom/videosdk`. It returns a VideoPlayer element, and the app has to append that element to the DOM.

```javascript
import { VideoQuality } from '@zoom/videosdk';

const videoElement = await stream.attachVideo(userId, VideoQuality.Video_360P);
document.getElementById('video-container').appendChild(videoElement);
```